A reporter named Lucia has a working crawler that collects public notices from a city website. She has been starting it by hand on her laptop, and she would prefer that it run on a timetable with some way to keep watch on the runs.

Lucia built the crawler with the Zyte Web Data plugin for Claude Code, which generates Scrapy spiders (programs that crawl sites and extract data) from plain-English prompts. The plugin has a command for this step:

```
/scrape-deploy
```

According to the plugin's listing, `/scrape-deploy` deploys finished spiders to Scrapy Cloud for scheduled, monitored crawls. It applies to a spider that is already complete, such as one assembled by the five-stage `/scrape` workflow. Deployment is optional, since the generated Scrapy project can also be run independently.